**Placement and folder-name rules for skill lines**

A skill line, `@.claude/skills/<folder>/SKILL.md` in the root `REVIEW.md`, is included by Claude Code's Code Review only if it is placed correctly. Keep it out of code fences, and close every HTML comment and every `<pre>`, `<script>`, `<style>`, or `<textarea>` block above it. The skill's folder name must have no spaces. A line with a space in its path stays in `REVIEW.md` as plain text, and the check run doesn't report it as a skipped include.